**Design note: cost visibility and retention for a service built on Claude Managed Agents**

This note records how our service observes spending on Claude Managed Agents sessions and what it does with them afterwards.

**Enforcement.** Spend limits come from a session budget, the platform's own cap. We don't poll usage and interrupt sessions ourselves, since the platform checks the budget ahead of every model request.

**Request-level detail.** For efficiency analysis we store each `span.model_request_end` event. Its `model_usage` field supplies four counts: `input_tokens`, `output_tokens`, `cache_read_input_tokens` and `cache_creation_input_tokens`. We also keep `is_error`, `model_request_start_id` and `processed_at` from the same event.

**Session-level totals.** The dashboard reads cumulative totals from the `usage` field of the session object, which holds the same numbers that the `session.usage` event reports. A drill-down view shows the `list_cost` and `active_seconds` found in each thread's own `usage`.

**Server tool counts.** The `server_tool_use` object reports `web_search_requests` and `web_fetch_requests`. The dashboard charts only the first. Because web fetch is not metered, the second is informational and is currently 0 for every session, so a chart of it would wrongly suggest that no fetching took place.

**Retention.** No scheduled job archives or deletes sessions. Both operations are one-way and run only when a user explicitly asks. In the TypeScript SDK's beta sessions resource:

```typescript
// Read-only afterwards; cannot be unarchived
await client.beta.sessions.archive(sessionId);

// Permanent removal
await client.beta.sessions.delete(sessionId);
```

**Shared resources.** Agents and environments are excluded from automated cleanup too. Archiving one can't be reversed, and new sessions are unable to reference an archived agent or environment, so an accidental archive would stop the service from launching new runs with that resource.